Who created a project is shown in the Claude Compliance API's project details, though not in every case. Two situations produce null: the creator's account was deleted, or the creator has stopped being a member of any organization that the key may read. Otherwise the response gives the creator's `email_address` and an `id`, which is a tagged ID. Both are nested in the field called `user`.